**Q: Is there a short snippet I can drop in to test raw video capture in the Zoom Windows Meeting SDK? I don't want to rework everything just to see if frames arrive.**

Yes. The Zoom plugin's troubleshooting guide offers a quick test for missing raw video, to be run after your app has successfully joined the meeting. It gets an `IMeetingRecordingController*` from the meeting service and starts raw recording. It then gets an `IZoomSDKVideoSource*` from the raw data helper and subscribes to a user's video:

```cpp
// After successfully joining meeting
IMeetingRecordingController* recordingCtrl = meetingService->GetMeetingRecordingController();
recordingCtrl->StartRawRecording();

IZoomSDKVideoSource* videoSource = rawDataHelper->GetRawdataVideoSourceHelper();
videoSource->subscribe(userId, Raw_Video_On);
```

The symptom that it targets is `onRawDataFrameReceived()` never firing.